**How Dynamic Filtering Changes Web Search in Claude**

An agent that searches the web spends a great many tokens. With basic web search tools, it has to issue a query, pull the search results into its context, fetch complete HTML files from several websites, and then reason over the whole mass before it can respond. Anthropic's account of the problem is that much of what a search drags in is often irrelevant, and that this irrelevant material lowers the quality of the response.

Dynamic filtering addresses this by placing a step between retrieval and reading. Anthropic's web search and web fetch tools automatically write and run code that post-processes the query results. Claude then keeps the relevant parts and discards everything else before anything is loaded into the context window, so it no longer has to reason over full HTML files.

Anthropic released these new versions of the two tools on February 17, 2026, alongside Claude Opus 4.6 and Sonnet 4.6. In them, Claude natively writes and executes code during a web search, with the aim of better accuracy and token efficiency.

The idea predates the release. Anthropic said it had already found filtering with code to be effective in other agentic workflows and had added code execution and programmatic tool calling to its API to support it natively. Dynamic filtering extended those techniques to web search and web fetch.

One customer described the behavior in practice. Gareth Jones, Product and Research Lead at Quora, said of Claude Opus 4.6 with dynamic filtering: "The model behaves like an actual researcher, writing Python to parse, filter, and cross-reference results rather than reasoning over raw HTML in context."